`IMeetingAICompanionController` is the controller for AI Companion features in the Zoom Windows Meeting SDK. It sits at Level 2 under `IMeetingService` and is obtained with `GetMeetingAICompanionController()`. The singleton hierarchy guide in the partner-built Zoom plugin, part of Anthropic's knowledge-work-plugins repository, gives it three Level 3 helpers: `IMeetingAICompanionSmartSummaryHelper`, `IMeetingAICompanionQueryHelper` and `IMeetingSmartSummaryHelper`. The last of these, `IMeetingSmartSummaryHelper`, is deprecated.